"Campaign-Mode Channel Router" is a Zoom Contact Center scenario in the Zoom plugin, a partner-built plugin in Anthropic's knowledge-work-plugins repository. It selects a channel at runtime for each campaign from four options: chat, video, ZVA or scheduled callback. The app fetches campaigns by API key, inspects the campaign channels, and builds a channel-specific item with campaign mode. Before opening the new channel, it releases any previous conflicting service.